The `source` field of a `search_result` block in the Claude API is a required string that identifies where the content came from, and citations carry it back to the application. A URL such as `https://example.com/article` is one valid value, but a URL isn't mandatory. Any stable string works, including an internal identifier like `kb://article-1234`.